A model upgrade on the Claude Platform often lowers cost, though not always. Across the upgrades Anthropic measured, typical workloads cost up to 40% less, and cost per solved task on a coding benchmark fell by up to 87%. Two upgrades cost more in some tests. Quality did not drop on SWE-bench Pro or Terminal-Bench 3, and most upgrades gained there. The exception on quality was Claude Fable 5.2, which scored lower on one research benchmark. Latency was neutral.